A backend developer committed a project config that exempted a build command from restrictions, allowed an extra download host and added a writable cache folder. On company laptops, none of it affects Claude's shell commands.

The company's managed policy explains it. In Claude Code v2.1.285 or later, when managed settings set `sandbox.enabled` to `true` and either `sandbox.network.allowManagedDomainsOnly` is `true` or `sandbox.allowUnsandboxedCommands` is `false`, these entries in a repository's `.claude/settings.json` and `.claude/settings.local.json` are ignored for sandboxed commands:

- List entries in `excludedCommands`, `ignoreViolations`, `allowedDomains`, `allowUnixSockets` and `allowMachLookup`
- Port values in `httpProxyPort` and `socksProxyPort`
- Write paths from `allowWrite`, `Edit` allow rules and `additionalDirectories`
- Hosts from `WebFetch` allow rules

His exemption, host and folder all fall into these groups. If the repository needs them, an administrator moves the entries to managed settings.